The Group mappings page in the Claude for Government organization admin portal connects directory groups to access levels. Once a SCIM connection is in place, the directory's groups appear there, and an organization owner can map each one to a seat tier (a named level of access to Claude models and usage limits) and to a role (which controls access to the admin portal). The list to choose from includes every group synced to the tenant. A mapping that an owner adds, however, applies only to the members of that owner's organization.